Preserved-thinking migration applies to Claude API applications whose code edits conversation history. Under preserved thinking, the API checks some history edits, so an application that changes earlier turns before sending them is a candidate for the migration. Which particular edits are checked should be confirmed in the Preserved Thinking documentation. History edits carry a separate cost as well, because altering anything already sent can restart the prompt cache.